Law students at a moot court society are building a Claude-powered study aid that fetches court opinions before answering. Some opinions run to 25,000 tokens, and the developer planned to turn each into a single vector, having read that Voyage AI's models take 32,000.

This fetch-then-answer pattern is retrieval-augmented generation (RAG), and it uses text embeddings, which come from a third party since Anthropic offers no embedding model. Voyage AI by MongoDB has `voyage-law-2`, optimized for legal retrieval and RAG and listed under the previous generation.

Its limits differ from the rest. The context length is 16,000 tokens, half the 32,000 of Voyage AI's other text embedding models, so a 25,000-token opinion does not fit whole and has to be split or sent to another model. It also outputs 1024 dimensions only. MongoDB's documentation on model lifecycle gives its status and recommended replacement.